A candle seller with an online store and a separate accounting system asks whether connecting more tools would change how his cash forecast is calculated.

It would not. The cash-flow-snapshot skill in Anthropic's small-business plugin maps extra sources in `reference/v2_sources.md` and calls them "additional legs into the same model," with the forecast logic unchanged. Shopify supplies payments inflow timing, often the largest single inflow for a commerce business, and it settles on a delay worth modeling. NetSuite is a ledger of record, common at the larger end of the segment, and provides accounts receivable, accounts payable, fixed costs and the cash balance via reports and SuiteQL. Xero is also a ledger of record, providing aged receivables, bills, bank balances, and the organisation's currency and financial year.